The maker of a knitting pattern converter has been testing with a personal key and now wants an ordered checklist for going live with no server.

App Attest is the mode for that in Claude for Foundation Models, a beta Swift package for the OS 27 betas and Xcode 27 (beta). It requires the admin role in the Claude Console organization.

1. In Xcode, add the **App Attest** capability to the app target under **Signing & Capabilities**.
2. Open `platform.claude.com/keys/app-integrations` and click **Create app integration**.
3. Enter a name and select the workspace to bill. It can't be changed later, and Anthropic Human Review must not be turned off there.
4. Enter the Apple Developer Team ID and up to 32 bundle IDs, then click **Create app integration**.
5. Copy the `clid_...` client ID from the **Overview** tab.
6. Pass it in code and test on a physical device:

```swift
ClaudeLanguageModel(name: .sonnet5, auth: .appAttest(clientID: "clid_..."))
```